**Q: Is there a Claude plugin that can pull the singing out of a song?**

Yes. Vocal Remover, a plugin listed in the Claude marketplace and made by MegaScenes, does this. It takes a song from your MegaScenes library and splits it in one of two ways. The first gives you two files, one holding the instrumental and one holding the vocals. The second splits the song into six stems, a stem being one separated part of a recording. MegaScenes describes the two-file split as being for karaoke, covers, practice and remixes. The plugin's marketplace page has an "Add to Claude" link.